A community radio producer named Tobias is preparing a segment on local transit changes. He needs current information from the web, and a listener has also sent him a link to a long article whose text he wants to work with in Claude.

Both needs match what the Exa connector's listing in the Claude marketplace describes. The listing calls the product Exa MCP and says that it provides real-time web searches and can extract content from any URL, that is, from any web address. Real-time search speaks to his need for current material, and URL extraction speaks to the article link. These are the listing's own claims about the connector.

Tobias can add Exa from its page at https://claude.com/marketplace/plugins/exa-connector by choosing "Add to Claude." Among the tools listed there is `web_search_exa`.